Anthropic's Claude Code Analytics Admin API exists to help an organization monitor, analyze and optimize its adoption of Claude Code. It has five uses: developer productivity analysis (sessions, lines of code, commits, pull requests), tool usage metrics (acceptance and rejection rates), cost analysis (token usage and estimated costs by Claude model), custom reporting for executives and management teams, and usage justification, meaning metrics that support keeping and expanding adoption internally.